"✗ ERRORS DETECTED - REVIEW BELOW" appears in a model's Master Status when even one group of audit checks fails; only a pass in every group produces "✓ ALL CHECKS PASS". Clearing the error means locating the areas highlighted in red, working out which check category failed, going to the tab where the figures originate to investigate, correcting the underlying problem, and confirming on the Checks tab that it is resolved. This master check and quick debug workflow come from the 3-statement-model skill in Anthropic's model-builder agent plugin.